**Model IDs and versioning: what the page covers**

At https://platform.claude.com/docs/en/about-claude/models/model-ids-and-versions, the Claude Platform page "Model IDs and versioning" explains how three things work: Claude model IDs, aliases, and pinned snapshots. A model ID is the string that identifies a model on a given platform, such as `claude-opus-5-5` for Claude Opus 5.5 on the Claude API. The Claude Opus 5.5 overview lists that model's ID on each platform and points to "Model IDs and versioning" for the explanation of how identifiers work.